# Troubleshooting: Claude Code sessions, messages and goals

Cross-session messaging lets Claude Code sessions find each other with the `ListAgents` tool and write to each other with the `SendMessage` tool. Run `claude --version` first, because several symptoms below were addressed in specific releases.

**Cross-session messaging is missing on Windows.** Version 2.1.239 (August 21, 2026) brought it to Windows, matching macOS and Linux, so sessions across your machines could discover and message each other.

**A reachable teammate looks absent.** Before 2.1.239, `ListAgents` and `/list-agents` showed only subagents and other sessions. That release added live teammates to both. It also made `ListAgents` tell a session its own name, which is the name peers use to message it.

**A send reports "refused".** The target session on this machine rejects inbound messages, for example through `crossSessionInbound: "refuse"`. Version 2.1.238 (August 20, 2026) introduced this report. Earlier, such a send looked like a silent success.

**Messages vanish without a trace.** An inbox can drop messages because of a rate limit or a full queue. Version 2.1.238 made the dropping session tell the sending session.

**A resumed session has lost its goal.** For `/goal`, 2.1.239 made a session resumed from the `claude --resume` picker restore its active goal.

**Goal check-ins arrive less often than before.** Version 2.1.239 replaced the fixed 30-minute repeat for check-ins on long-running background work with a backoff of 30 minutes, then 1 hour, then every 2 hours. Version 2.1.246 (August 25, 2026) later capped idle sessions at three such check-ins per goal, with your next message allowing three more.